A QA tester sets the fake download's contents to an empty string, expecting the claude-agent-sdk-python download script to reject a blank file. The stub writes its default script anyway, and the branch she meant to test never runs.

The cause is the shell expansion in the stub `curl` of the `verify` skill's harness. `${CURL_BODY:-default}` treats an empty value as unset, so an empty `CURL_BODY` falls back to the default in this line:

```bash
[ -n "$out" ] && printf '%b' "${CURL_BODY:-#!/bin/bash\necho hi\n}" > "$out"
```

The skill's fix is a separate `curl` stub for the empty-body branch of `download_cli.py`, one that produces an empty output file:

```bash
: > "$out"
```

With that stub on the `PATH`, she can confirm that the body check refuses the empty body with no retry.